**I'm trying to pull the names of the MCP servers attached to my agents out of Terraform, but `mcp_servers` doesn't seem to have a `name` directly on it. How is it laid out?**

The name is one level further down. In the `anthropic_beta_agents` data source of the Anthropic Terraform provider (public beta), each entry of `items.mcp_servers` has a nested attribute called `url`. That nested object holds two read-only Strings: `name`, the server's name, and `url`, its address. The inner `url` string is marked Sensitive, and `name` is not. The full schema paths are `items.mcp_servers.url.name` and `items.mcp_servers.url.url`.

```hcl
data "anthropic_beta_agents" "all" {}

output "mcp_names" {
  value = [for s in data.anthropic_beta_agents.all.items[0].mcp_servers : s.url.name]
}
```